Late on a Friday, a backend engineer at a meal-kit company sees a PayPal request fail in the logs with a short code she doesn't recognize. She wants to know what it means and what she should change.

Her team has the PayPal plugin for Claude, which is listed in the Claude plugin marketplace on claude.com. Among its slash commands is this one:

```
/explain-error
```

The listing says the command explains a PayPal API error code or message and provides actionable solutions. It covers both forms, so it suits her whether the log holds a terse code or a longer message, and it addresses both of her questions: the meaning and the remedy. For a broader problem with no clear error to point to, the same plugin offers `/doctor`, which scans the codebase, environment and API usage patterns and then offers targeted fixes.